Files whose names end in `.go` have a matching language server plugin for Claude Code. Anthropic's claude-plugins-official repository contains it, and its README gives `.go` as the supported extension, with no other extension listed beside it. The plugin in question is gopls-lsp, which provides a Go language server for code intelligence, refactoring, and analysis.